`client.beta.sessions.create` in the Anthropic Python SDK starts a Claude Managed Agents session. The call below passes an existing agent by ID and version, the `environment_id` of an existing environment, and `async_tools={"type": "enabled"}`. The object that comes back exposes `session.id` and `session.status`, which the last line prints.

```python
session = client.beta.sessions.create(
    agent={"type": "agent", "id": agent.id, "version": agent.version},
    environment_id=environment.id,
    async_tools={"type": "enabled"},
)
print(session.id, session.status)
```